Mei is adding a settings screen to an admin tool written in TypeScript. For one Claude Platform user profile at a time, the screen has to show the Google-related settings that govern data and then save an edit. She can't tell whether reading and saving need two different addresses.

They share one. The Anthropic TypeScript SDK has a beta resource for a profile's Google data controls at `client.beta.userProfiles.providers.google.dataControls`. Its `retrieve` method reads them with a GET, and its `update` method changes them with a POST. Both target /v1/user_profiles/{user_profile_id}/providers/google/data_controls, both take the user profile ID as the first argument, and both return `BetaGoogleManagedDataControls`, so her screen handles a single type.

```ts
// client: the SDK client; readParams, changes: request parameters
const current = await client.beta.userProfiles.providers.google.dataControls.retrieve(userProfileID, { ...readParams });
const saved = await client.beta.userProfiles.providers.google.dataControls.update(userProfileID, { ...changes });
```